**Getting the next batch of RBAC Groups**

When a Claude Enterprise tenant holds more RBAC Groups than fit on one page, the remaining groups are fetched with a follow-up call to `GET /v1/organizations/rbac_groups` on the Claude API. Take the `next_page` token that the previous List RBAC Groups response returned and send it back as a string in the optional query parameter named `page`. The RBAC Groups API is limited to Claude Enterprise organizations. Below, the shell variable `NEXT_PAGE` holds the token from the earlier response:

```bash
curl "https://api.anthropic.com/v1/organizations/rbac_groups?page=$NEXT_PAGE" \
    -H 'anthropic-version: 2026-10-21' \
    -H "Authorization: Bearer $ANTHROPIC_API_KEY"
```